`group.actor` on a Usage and Cost Analytics API cost row identifies the Claude Enterprise member when the rows are grouped by actor. It provides `group.actor.user_id` and `group.actor.email_address`. The row's `cost.amount` gives that member's spend in minor units of `cost.currency`, such as cents. Python SDK code checks the actor before reading its user ID:

```python
client = anthropic.Anthropic()

cost_rows = client.beta.organization.analytics.cost.list(
    starting_at="2026-06-01T00:00:00Z",
    actor_types=["user_actor"],
    group_by=["actor"],
    limit=1000,
)

for cost_row in cost_rows:
    actor = cost_row.group.actor
    if actor is not None and actor.type == "user_actor":
        print(f"{actor.user_id}: {cost_row.cost.amount}")
```